Filling in an application, a research operations manager at a drug discovery company reaches the question of what the work is and which categories it belongs to. His scientists want to design new small proteins on a computer and test them in simulation against targets the company already pursues.

The use case template in the Binder Gauntlet guide (Anthropic's anthropics/life-sciences repository) answers both points in its first line. It declares computational design and in-silico screening, meaning screening by computation, of de novo protein binders against named targets in the organisation's discovery portfolio. It files that work under two categories:

- "Drug and countermeasure discovery and preclinical support"
- "Bioinformatics, computational biology, and research data infrastructure"

The guide says these are the program's published category names, so he can use them as written if they match his team's work.